A developer is porting an invoice-entry robot, which reads the screen and types into an accounting program, from the Claude API to Amazon Bedrock's InvokeModel API (`bedrock-runtime`). The old code set an `anthropic-beta` HTTP header, and she is looking for the equivalent place.

The robot uses `computer_20251124`, a beta version of Claude's computer use tool for screenshot, mouse and keyboard control. That version needs the beta value `computer-use-2025-11-24` on every request. With InvokeModel, the value travels in the request body, inside the `anthropic_beta` array, instead of in a header. The relevant part of the body looks like this:

```json
{
  "anthropic_beta": ["computer-use-2025-11-24"],
  "tools": [
    {
      "type": "computer_20251124",
      "name": "computer",
      "display_width_px": 1024,
      "display_height_px": 768,
      "display_number": 1
    }
  ]
}
```

She drops the header from her port and adds the array to each InvokeModel request.